# Troubleshooting: generated frontends look generic or do not match each other

These entries follow the Claude Cookbook guide "Prompting for frontend aesthetics" (October 21, 2025), whose notebook calls `claude-sonnet-5-5` with the Anthropic Python SDK.

## Symptom 1: the design is bland

**Cause.** The guide concludes that Claude's design capabilities are strong but that it falls back on safe, generic choices without guidance.

**Fix.** Add design guidance to the system prompt. Three techniques work reliably: target specific design dimensions, reference concrete inspirations, and explicitly tell Claude to avoid common defaults.

## Symptom 2: each generation has a different look

**Cause.** The guide's full aesthetics prompt asks for variety between light and dark themes, fonts and aesthetics, so it does not fix one look.

**Fix.** Switch to isolated prompting, which replaces the full prompt with guidance on a single dimension (typography, color or motion) or a single theme. Generation is faster and the output is more predictable. For consistency across several generations, use a theme-constraint prompt, which locks in one aesthetic. The guide's example is Solarpunk:

```python
SOLARPUNK_THEME_PROMPT = """
<always_use_solarpunk_theme>
Always design with Solarpunk aesthetic:
- Warm, optimistic color palettes (greens, golds, earth tones)
- Organic shapes mixed with technical elements
- Nature-inspired patterns and textures
- Bright, hopeful atmosphere
- Retro-futuristic typography
</always_use_solarpunk_theme>
"""

generate_html_with_claude(
    BASE_SYSTEM_PROMPT + "\n\n" + SOLARPUNK_THEME_PROMPT,
    "Create a dashboard for renewable energy monitoring",
)
```

Here `BASE_SYSTEM_PROMPT` is the notebook's prompt for role, tech stack and output format. The helper `generate_html_with_claude` takes a system prompt and a user prompt, streams the response, then saves and opens the HTML. Keep the same combined system prompt for every page in the set and change only the user request.